Moving a tool-using application from a Claude 4.6 or earlier model to a Claude 4.7 or later model can raise its fixed input overhead by 229 tokens per request. The cause is the definition of the text editor tool, `text_editor_20250728`, which needs 745 additional input tokens on the older group and 974 on the newer one. Claude Mythos Preview uses the 974 figure too. These tokens sit on top of the base tokens, and all of them are billed at the model's ordinary token prices.